**Q: I'm browsing my Redis database after trying the Python Claude Agent SDK's `RedisSessionStore` example, and I see several kinds of keys. What's in each?**

The reference adapter, which implements the SDK's `SessionStore` interface for transcripts, uses four key shapes:

```
{prefix}:{project_key}:{session_id}             list
{prefix}:{project_key}:{session_id}:{subpath}   list
{prefix}:{project_key}:{session_id}:__subkeys   set
{prefix}:{project_key}:__sessions               zset
```

The first list holds the main transcript, one JSON entry per element. The list ending in a subpath holds a subagent's transcript entries, and the `__subkeys` set records which subpaths exist under that session. The `__sessions` sorted set maps each `session_id` to its mtime in milliseconds.

Because `:` separates key parts, any `project_key` or `session_id` you derive outside the SDK must not contain it. The SDK's `project_key_for_directory()` and UUID session IDs are already safe.